**Q: My organization turned off the Sonnet version that one of my scheduled tasks uses in Claude Code on the web. A colleague says that the task will jump to Opus. Is she right?**

She is describing the earlier behavior. In the Claude Code 2.1.352 release (December 17, 2026), Claude Code on the web changed how it handles scheduled tasks whose model the organization turned off. A Sonnet task, for example, was changed to usually run on the newest Sonnet that is still allowed, instead of switching to Opus.

The word "usually" matters: the newest allowed Sonnet is the typical outcome and not a guarantee. Sonnet is one example of a change that covers scheduled tasks whose model was turned off.